Inviting a guest and checking them in through the Zoom API are separate permissions: `visitor_management:write:invitation` sends the invitation and `visitor_management:write:check_in` checks the visitor in. Changing or removing an invitation takes `visitor_management:update:invitation` or `visitor_management:delete:invitation`. Looking one up by invitationID takes `visitor_management:read:invitation_details`, and listing visitors by location takes `visitor_management:read:list_invitations`. All six also come with an `:admin` suffix. The Zoom plugin in Anthropic's knowledge-work-plugins repository groups them under Zoom Rooms Visitor Management in its granular-scopes reference.